Microsoft / Mojang own the Minecraft game, its characters and its trademarks, and Anthropic has no affiliation with them, no endorsement from them and no sponsorship from them. Anthropic says so in the README of a workshop that uses the game, where it also states that the session does not count as an official Minecraft event. That workshop is Agent Battle, kept in the `anthropics/cwc-workshops` repository.